Starting over is not the only option when a connection drops halfway through a streamed reply from a Claude 4.5 or earlier model. Whether the cause was the network, a timeout or some other error, the Claude Messages API request can be continued from where the output stopped, so the full response is not processed a second time. This is the capture-and-resume strategy. It has limits: only text can be resumed, because a half-received `tool_use` or `thinking` block is not recoverable, and an interrupted request with strict tools or structured outputs must be resent with its partial output thrown away.